**New to the `@zoom/rtms` package. How do I get at the transcript and chat, and how do I know who said what?**

You attach callbacks to a client created with `new rtms.Client()`. The Realtime Media Streams (RTMS) quickstart in the Zoom plugin for Claude shows four of them: `onAudioData`, `onTranscriptData`, `onChatData` and `onScreenShareData`. Each one is called with the same three arguments, `(data, timestamp, metadata)`, and the participant's name is in `metadata.userName`. For transcript and chat, the example prints `data` next to that name:

```javascript
client.onTranscriptData((data, timestamp, metadata) => {
  console.log(`${metadata.userName}: ${data}`);
});

client.onChatData((data, timestamp, metadata) => {
  console.log(`[Chat] ${metadata.userName}: ${data}`);
});
```